**Reacting to idle teammates and knowing which agent acted**

Sofia coordinates several agents that produce documentation together. She wants her code to react when one of them runs out of work or a task is done, and her logs currently do not say which agent triggered an entry. She uses the Claude Agent SDK for TypeScript, where hooks are code that runs on agent events.

Version 0.2.33 added two hook events for the first goal, `TeammateIdle` and `TaskCompleted`, with the corresponding types `TeammateIdleHookInput` and `TaskCompletedHookInput` for typing her handlers.

Version 0.2.69 addressed the logging gap by adding two fields to hook events. `agent_id` is there for subagents, the helper agents that handle delegated tasks. `agent_type` is there for subagents and for `--agent`. Sofia can write both fields into each log line on 0.2.69 or later.